`path_prefixes` (Java, PHP: `pathPrefixes`; C#, Go: `PathPrefixes`) is no guide to the paths of a read-only Claude Tag Bundle credential. The Claude Tag API (beta, Claude Enterprise organizations only) returns `null` in that field for every read-only credential, whichever paths it matches. SDKs present the value as `None` in Python and Rust, `nil` in Ruby and Go, and `Optional.empty()` in Java. Check the real paths in claude.ai.